**Q: I'm new to Managed Agents. If I ask Claude to walk me through setting up the knowledge-wiki quickstart from anthropics/claude-quickstarts, am I right that it's meant to follow a written procedure instead of working out the steps on its own?**

That's right. The quickstart's `CLAUDE.md`, its agent guidance file in `managed-agents/knowledge-wiki`, tells Claude that when a user asks to be walked through the setup, it should read `skill.md` in that same directory and follow it step by step. The instruction is explicit: "Do not improvise the setup". The file gives its reason by naming three things that all matter: the SDK version, the SEC user-agent and the fetch order.